**Destination guard in MCP Inspector v2**

The destination guard is a check that every Node client and the web backend of the MCP Inspector (v2) apply to OAuth discovery, registration, token exchange and revocation traffic. It exists because the MCP server under test names those URLs. The guard allows only `http` and `https`, and it refuses link-local and cloud metadata addresses:

- `169.254.0.0/16`, `100.100.100.200` and `192.0.0.192`
- their IPv4-mapped and NAT64 IPv6 forms
- `fe80::/10` and `fd00:ec2::254`

Loopback, private (RFC 1918) and CGNAT addresses remain reachable, because local and LAN servers are legitimate targets.